Imagine one run in Claude Managed Agents (beta) that should use a different set of tools, while later runs go on using the agent as defined. A per-session override fits this case. The session refers to the existing agent and supplies its own model, system prompt or tools, and the change reaches no further than that single session. It is requested by giving the session's `agent` field in its `agent_with_overrides` form.